**Q: Besides sending messages, which Claude API endpoints and features fall under Anthropic's BAA? Token counting and computer use are the ones I care about.**

Both are on the list. On a HIPAA-ready API organization, these are covered as Eligible Services under Anthropic's Business Associate Agreement (BAA):

- Token Counting API
- Models API
- Org Management API
- Compliance API
- Computer Use

Check when your organization accepted its agreement, because this coverage applies only under versions of the BAA accepted after 4/1/26. Also keep the two computer use features apart. Computer Use on the first-party API is covered under those terms, while Claude Code Computer Use (beta) is not covered under the BAA.